Two constant system prompts, one for each Claude model in a routed conversation, look safe because neither is ever rewritten. They still invalidate reasoning when one model runs the prefix check, the test for an unchanged history, on thinking blocks written by the other; separate tool sets do the same. Diffing the logged requests cannot settle the matter here, as it may raise a false alarm or miss a rejection, and only the API's response confirms it. This is the per-model prompt break in preserved thinking.